**Why a device keeps its old configuration instead of the admin console's**

A Claude Desktop device doesn't switch to the Enterprise Admin Console's configuration on its own when locally deployed settings include a key outside the app-behavior keys. It stays on those local settings until the user moves it to the console, a step that admins can block or restrict to their organization. On Linux the settings live in `/etc/claude-desktop/managed-settings.json`, on Windows they are a registry policy, and on macOS they are a configuration profile. All three forms are called a managed profile.